**Output styles in the Claude Agent SDK**

Output styles are a Claude Agent SDK feature that lets a single agent write differently depending on who reads its answers. Each style is defined in its own markdown file. An agent may serve people with different levels of expertise or different priorities, and a style per segment covers those differences without a separate agent for each group. The Claude Cookbook's chief of staff agent, written with the Python SDK, defines an `executive` style and a `technical` style for the same agent.